The head of engineering at a logistics firm has a promising prototype built with an AI coding assistant. His worry is the next step: how another company got from an experiment to something running in production, and what went wrong along the way.

David Cramer, co-founder and CPO of Sentry, tells that story in the on-demand webinar "Building with MCP and Claude Code: Sentry's 0 to 1 Story". He walks through Sentry's adoption of Model Context Protocol (MCP) and Claude Code from initial exploration to production deployment. His account covers the decision-making process, the technical architecture choices, and the strategies Sentry used to get its team to adopt the tools. He also describes the obstacles Sentry faced, the solutions that worked, and the impact on productivity and code quality. The engineering head can compare each stage with his own plan.